**Q: Our Inference hooks circuit breaker tripped. I fixed the endpoint and hit save on the settings just to be safe, but an hour later inspection is still off. Isn't it supposed to recover on its own?**

Saving the settings turned off the automatic recovery. After a trip, which the Claude Compliance API logs as `inference_hooks_circuit_breaker_tripped`, inspection normally turns back on by itself once your organization's Inference hooks endpoint returns a valid allow or deny answer to Anthropic's test request, at least 3 minutes after the trip. If an administrator saves the Inference hooks settings after the trip, even without changing anything, or generates a new signing secret, that self-recovery stops. Inspection then stays off until an administrator re-enables Inference hooks inspection, which is the step you need now.